An Apple Vision Pro simulator in the iOS Simulator pane of Claude Code Desktop accepts mouse and keyboard input for a visionOS app. Clicking the simulator's screen is a tap, and typing enters text. Click and hold performs a pinch and hold, while dragging performs a pinch and drag. The **Home** button under the screen opens Home View. For a two-handed zoom, ask Claude to zoom. The pane is in public beta on macOS, and this device requires Claude Desktop v18.35363.0 or later and the visionOS simulator runtime.